**Meeting minutes: speed and spend review for a Claude Fable 5.2 report generator**

*Background.* The service calls `claude-fable-5-2` through the Messages API. It runs an interactive drafting screen and an overnight analysis job.

*Item 1: proposal to disable thinking on the drafting screen.* Withdrawn. Claude Fable 5.2 has one thinking mode, adaptive thinking, in which the model decides how much to think. The mode is always on and no setting switches it off.

*Item 2: effort.* The group agreed that the effort parameter is the setting to work with, since it governs thinking depth, latency and cost on Claude Fable 5.2. Neither workload sets it today, so both run at the Claude API default of `high`. Anthropic advises picking a level for each workload, so the drafting screen and the overnight job will be evaluated separately. Owner: Wen.

*Item 3: fast mode.* Fast mode delivers faster output from Claude Fable 5.2 in Messages API requests, and it is billed at premium pricing. The group saw a case for it on the drafting screen, where a person waits for the text. Nobody waits on the overnight job, so it will not pay the premium. A decision follows once the effort results are in. Owner: Adaeze.

*Item 4: hardcoded limits.* The cost estimator stores the 1M-token context window and the 128K-token maximum output of Claude Fable 5.2 as constants. Limits and capabilities can be queried programmatically with the Models API, so the estimator will read them from there. Owner: Wen.